**Claude Code in GitHub Actions: feature flag loading**

Claude Code in GitHub Actions changed how it loads feature flags in version 2.1.359, released January 5, 2027. After the update, it fetched them without naming the repository or the person who started the run. The release gave a simple reason for dropping these names: no flag uses them.